**Deciding whether to use the Abacum plugin with Claude**

Four checks, drawn from the Abacum plugin's page in the Claude marketplace, help a team judge whether the plugin suits it.

**1. Does the team match the intended audience?** The plugin is built for finance and FP&A (financial planning and analysis) teams, together with the business leaders they plan with. Its answers come from data held in Abacum, a business planning platform.

**2. Can the user's account see the data in question?** Abacum's listing promises governed access to actuals, budgets, forecasts, scenarios and the model logic behind every number. It also sets the limit that Claude reaches only what the person's Abacum user can see. Data outside that account's view is, by the listing's account, outside Claude's reach too.

**3. Has the team looked at the tools named for editing?** Seven of the plugin's tools concern input tables and edits. Three are named for finding, describing and reading: `abacum_find_input_tables`, `abacum_describe_input_table` and `abacum_read_input_table_rows`. Two are named for previewing: `abacum_preview_input_table_edits` and `abacum_preview_version_edits`. The remaining two, `abacum_apply_input_table_edits` and `abacum_edit_input_table_values`, are named for applying edits and editing values.

**4. Is the developer trusted?** The marketplace page carries this warning: "Only use plugins from developers you trust." It gives the reason as well. Anthropic has no control over which tools developers make available, and it cannot verify that those tools will work as intended or that they will stay unchanged. The tool names above are the ones listed on the page, and the warning about change applies to them.